Research that "would take dozens of hours" now shows up "in a matter of minutes," by Joel Hron's account in July 2026, and professionals treat the result as a starting point to evaluate and refine. The speedup followed a rebuild of legal research around agents tuned for "not just search and not just retrieval, but citation validation and verification," designed so people can review, verify and apply judgment. Hron is CTO of the company that did the rebuild, Thomson Reuters.